**Q: New to the Claude Agent SDK here. How do I indicate that calling my custom tool twice changes nothing further, or that it talks to outside services?**

Two tool annotations cover those cases. Annotations are optional Boolean metadata that describe how a custom tool behaves.

- `idempotentHint` states that repeated calls with the same arguments have no additional effect. It defaults to `false`, so set it to `true` when that describes your tool.
- `openWorldHint` states that the tool reaches systems outside your process. It defaults to `true`, which already fits a tool that calls an external API.

In TypeScript, pass them in the fifth argument of `tool()`, for example `{ annotations: { idempotentHint: true } }`. In Python, use `annotations=ToolAnnotations(idempotentHint=True)` on the `@tool` decorator, with `ToolAnnotations` imported from `claude_agent_sdk`. Neither hint is enforced, so each should match what the handler really does.